An operations manager at a mid-sized wealth firm is deciding whether automated review prep would work with the software her advisors already use. She needs to know which client-record, portfolio, custodian and estate systems it can read.

The `pre-meeting` skill in Anthropic's Claude for Financial Advisors plugin names its systems by kind of data:

- CRM context comes from Salesforce, Redtail or Wealthbox.
- Portfolio data comes from Orion Connect, Addepar or Envestnet/Tamarac.
- Custodial data comes from the custodian, Schwab.
- Estate and tax status comes from the estate platform, Wealth.com.

The plugin holds no client data itself. When an advisor runs the skill, Claude pulls what it needs from the connected third-party systems. A firm on Redtail and Addepar with Schwab as custodian would therefore find each of those three on the list, and the skill would draw on them once they are connected.